Grab's Merchant AI Assistant, powered by Claude, offers merchants both practical guidance and operational support, according to Anthropic's case study. As practical guidance, it detects missing menu photos and walks the merchant through adding them step-by-step. As operational support, it gives guidance on navigating the GrabMerchant app and the platform's features. These are two of the five kinds of help that the case study lists.